A finance operations lead is reviewing how Claude decides that an export worked. She had assumed that an empty GraphQL `errors` list, or a 200 response, settled the matter.

According to the tres-report-create skill in the TRES Finance plugin for Claude Code, a report can fail through two separate error channels. In the first, the trigger returns HTTP 400 with the problem under `error` / `error_type`, while GraphQL `errors` is empty or absent. The skill treats any non-empty `error` as a hard failure and forbids reporting success. In the second, the trigger returns 200 but the report later finishes with `status: ERROR`. Because of this second path, the skill says never to assume success from a 200 alone. Claude checks both: no `error` or `error_type` on the trigger, and a `status` that reaches `DONE` rather than `ERROR`.